**`seedance-2.0-r2v` versus `seedance-2.0-i2v` in the `quickdesign` Skill**

Two Seedance 2.0 video models are reachable through the `quickdesign` CLI: R2V (reference-to-video) and I2V (image-to-video). The `quickdesign` skill in anthropics/claude-plugins-community does not treat them as equals.

| Question | `seedance-2.0-r2v` | `seedance-2.0-i2v` |
|---|---|---|
| Role in the skill | Default for UGC, talking-avatar, promo, explainer and multi-scene work at any duration or segment count | Not chosen merely because a script is short |
| Animating one still | Works by passing one `--reference-image` | Adds nothing over R2V, per the skill |
| Primitives the skill relies on | Keeps `@Image1` references, several `--reference-image` flags and `--reference-audio` | Forfeits them |

The skill calls the name "i2v" misleading. An agent might reason that animating a static image is image-to-video work and therefore pick `seedance-2.0-i2v`. The skill rejects that chain: R2V stays the default even for a single still with no speech, because a later iteration may need the primitives that i2v gives up. R2V also covers 4-15s single shots as well as multi-segment jobs. Only an explicit user opt-in such as "use Sora 2", or R2V being unavailable in the registry, justifies a switch.

Those primitives do concrete work. Seedance 2.0 R2V, like the image-edit model `nano-banana-2`, takes multiple `--reference-image` flags, so a product photographed from two angles goes in as two references instead of one photo plus a prose description. Prompts point at references with the labels `@Image1`, `@Audio1` and `@Video1`.

The audio flag holds a voice steady across segments. Claude renders Segment 1, pulls out its audio with `ffmpeg -vn -acodec libmp3lame`, and supplies that mp3 as `--reference-audio` to Segments 2 through N. The skill warns that every segment otherwise picks a different voice.